**My company buys everything through Azure, so that's how we reach Claude. Is the cheaper-retry-after-a-refusal feature even offered there, and is it out of beta?**

It's offered, and it's still in beta. The feature is called fallback credit: a refused request returns a token, and a retry on another model that sends the token avoids paying the cache-write price for content the first model read from its cache.

On Microsoft Foundry (hosted on Azure), you use it through the Messages API, with four models listed:

- Claude Opus 5.5
- Claude Opus 5
- Claude Sonnet 5.6
- Claude Sonnet 5.5

Because of the beta status, send a header such as `fallback-credit-2026-07-01` on the first request and the retry. Managed Agents doesn't offer fallback credit.